**Briefing for security reviewers: what the openshell-policy ceiling leaves uncovered**

**Subject.** `managed-agents/self-hosted-sandboxes/openshell-policy` in Anthropic's claude-quickstarts repository. It places Claude Managed Agents sessions in NVIDIA OpenShell sandboxes and proves each sandbox's network policy against a ceiling, a signed file giving the most access that one kind of agent may hold. A profile is the set of files for one kind of agent. The README names several gaps, and four of them follow.

**Tools that run on Anthropic's side.** The ceiling has no effect on MCP servers, web search or web fetch, and the operator's firewall has none either. The quickstart's response is to turn such a session away at admission unless the profile accepts those tools. Admission runs on arrival of a work item and judges the agent as the API reports it.

**Sub-agents.** They use the same sandbox, token and policy as their session. A session that coordinates other agents is refused in the same way as one with web tools. The README's advice is to give different trust levels different sessions and profiles.

**Permission policies on sandboxed tools.** The agent can read its session token, and one of the routes pinned to its own session posts events to that session. According to the README, the public docs do not say which event types a session token may post. A permission policy such as `always_ask` on a tool that runs in the sandbox should therefore not be counted as a control independent of the agent.

**Secrets.** OpenShell has credential injection, but this quickstart does not wire it up. The README's instruction is: "Do not put secrets in a sandbox's environment or files."